**Prebuilt skills and self-hosted Claude Managed Agents**

Prebuilt skills, the ones that appear in the examples of Anthropic's hosted Skills guide for Managed Agents, aren't available on a self-hosted Claude Managed Agents server. An agent there gets skills through custom skills that you upload. Every custom skill keeps its files together in a single top-level folder, following this layout:

```text
my-skill/SKILL.md
```